# Questions and Answers for Authors of Custom Skills for Claude

**What file defines a skill?**
A skill for Claude is a folder of instructions, scripts and resources, and its `SKILL.md` file begins with a block of YAML frontmatter.

**How many frontmatter fields are mandatory?**
Two fields are required, `name` and `description`. The README of Anthropic's anthropics/skills repository shows them this way:

```markdown
---
name: my-skill-name
description: A clear description of what this skill does and when to use it
---
```

**How should `name` be written?**
It must identify the skill uniquely, in lowercase, with hyphens in place of spaces.

**What belongs in `description`?**
It should give a complete account of two things: what the skill does and when to use it.

**Can a custom skill be used through the Claude API?**
Yes. Developers can upload custom skills via the Claude API and can also use Anthropic's pre-built skills there. The Skills API Quickstart is the guide to consult.

**How are Anthropic's published skills licensed?**
Many of the skills in anthropics/skills are open source under the Apache 2.0 license.

**Have other companies published skills?**
The README's Partner Skills list highlights Notion and its "Notion Skills for Claude." Anthropic writes there that skills are a great way to teach Claude how to get better at using specific pieces of software, and that it may highlight some partner examples as it sees them.